**I assumed every class in the Anthropic Java SDK had a builder, so I went looking for one on `Model`. How am I meant to get a `Model` value, especially for a model the SDK doesn't list?**

That assumption holds for most request and response classes, but enum-like classes are excluded. An enum-like class represents a set of named values, and `Model` is one. These classes offer neither a builder nor `toBuilder()`.

You have two ways to get a value. For anything that the SDK already names, use the constant, such as `Model.CLAUDE_OPUS_5_6`:

```java
MessageCreateParams params = MessageCreateParams.builder()
    .maxTokens(1024L)
    .addUserMessage("Hello, Claude")
    .model(Model.CLAUDE_OPUS_5_6)
    .build();
```

For a value that has no constant, call the class's `of()` method, which for models means `Model.of()`.